**Measuring the answer rather than the wording**

When a Claude app returns a number, a closed-set label, structured data or a pass/fail result, code can decide whether it is right at no cost and with the same verdict every run. It might match exactly, look for a substring, validate JSON against a schema, compare a label, compile code or run a test. A paragraph of prose is different: many phrasings are valid, so such code becomes brittle and a model judge is the better tool. The code-based grader is called a programmatic check.